# Porting reference: status errors in the Anthropic Java, PHP and Ruby SDKs

Moving a Claude API client among Java, PHP and Ruby is largely a matter of renaming. Status classes live in the `com.anthropic.errors` package in Java, the `Anthropic\Core\Exceptions` namespace in PHP, and the `Anthropic::Errors` module in Ruby.

| HTTP status | Java | PHP | Ruby |
| --- | --- | --- | --- |
| 400 | `BadRequestException` | `BadRequestException` | `BadRequestError` |
| 401 | `UnauthorizedException` | `AuthenticationException` | `AuthenticationError` |
| 403 | `PermissionDeniedException` | `PermissionDeniedException` | `PermissionDeniedError` |
| 404 | `NotFoundException` | `NotFoundException` | `NotFoundError` |
| 409 | `ConflictException` | `ConflictException` | `ConflictError` |
| 413 | `ContentTooLargeException` | `ContentTooLargeException` | `ContentTooLargeError` |
| 422 | `UnprocessableEntityException` | `UnprocessableEntityException` | `UnprocessableEntityError` |
| 429 | `RateLimitException` | `RateLimitException` | `RateLimitError` |
| 504 | `GatewayTimeoutException` | `GatewayTimeoutException` | `GatewayTimeoutError` |
| 529 | `OverloadedException` | `OverloadedException` | `OverloadedError` |
| Every 5xx | `InternalServerException` | `InternalServerException` | `InternalServerError` |

**Where does simple renaming break?** At 401. Java calls the class `UnauthorizedException`, whereas PHP and Ruby build the name on "Authentication". In every other row, Java and PHP use identical names, and Ruby swaps the `Exception` suffix for `Error`.

**Does the "internal server" class mean only 500?** No. It covers the whole 5xx range, including 500, 504 and 529. A handler that treats gateway timeouts or overload separately must list those narrower classes ahead of it.

**How is a status without a row handled?** A 402 `billing_error` is one such case. Catch the class that covers every error response and compare its status:

- In Java, catch `AnthropicServiceException` and compare the result of `statusCode()`.
- In PHP, catch `APIStatusException` and compare `status`.
- In Ruby, rescue `APIStatusError` and compare `status`.

A port to the Rust SDK has a parallel step: compare `error.status()` when the status has no `ApiErrorKind` variant.